Lena, who builds mobile games, had been avoiding one Claude Code option because switching it on always pushed the effort level to the xhigh setting, and she wanted to stay lower for routine refactoring.

The option is Ultracode, and Claude Code 2.1.284 (September 28, 2026) separated it from the effort level. It became its own toggle in the `/effort` command, no longer forced xhigh effort, and stayed on at any effort level. Lena can press Tab in `/effort`, or type the state she wants:

```
/effort ultracode on
/effort ultracode off
```

The VS Code extension received a matching Ultracode on/off switch under the Effort slider in the same release, replacing the slider's former Ultracode stop. There the model pill shows "· Ultracode" whatever effort level is selected.